`low`, `medium` and `high` are three levels of the effort parameter, which sets how many tokens Claude spends responding on Claude Platform. At `high`, Claude spends whatever the task needs for excellent results, which suits complex reasoning, difficult coding problems and agentic tasks. At `medium`, token savings are moderate, for agentic tasks that balance speed, cost and performance. At `low`, the most efficient level, savings are significant and capability drops somewhat, which fits simpler tasks such as subagents. These descriptions are a general guide, and a model's recommended levels win where they differ.